**Interview question with a model answer: choosing an effort level**

*Question.* Your app sends product summaries through the Claude API, and every prompt caps the reply length. The team is moving to a newer Claude model. How do you pick the effort level, the setting for how many tokens Claude spends on a response?

*A strong answer.*

"I wouldn't carry the old level over untested. Claude models are each calibrated differently for effort, so adopting a model calls for a sweep, meaning the same requests sent at every level the model supports. I'd do the same when tuning an existing route.

"For input I'd take real summary requests from the app rather than a demo prompt, and plenty of them. Runs vary. When Anthropic ran one prompt three times per level on Claude Opus 5.5, a single `high` run used less thinking than any `medium` run did. So I'd compare averages over many prompts.

"Because our prompts fix the length, I wouldn't judge a level by the size of the reply. That Claude Opus 5.5 prompt requested a recommendation in under 200 words, and the visible reply held at about 400–480 tokens across all five levels while the thinking changed. I'd track thinking tokens separately for that reason.

"Last, I'd read the summaries. Tokens and seconds describe what a level spends, and only the text shows what we got for it."

*What the interviewer listens for.* The candidate re-tests per model, uses real traffic, averages over many prompts, separates thinking from the visible reply, and reads the answers.